The Session Join Pattern is an example in the Windows Video SDK skill of the Zoom plugin, a partner-built Claude plugin in the anthropics/knowledge-work-plugins repository. It shows C++ code that joins a Zoom Video SDK session on Windows and sums up the procedure in five ordered steps. First, initialize the SDK. Second, add the delegate, the object that receives SDK callbacks. Third, join with `audioOption.connect = false`. Fourth, run the Windows message loop. Fifth, connect audio in the `onSessionJoin` callback, which reports a successful join.